**Q: Most of my prospects are small private firms. I'm guessing the S&P Global Sales/BD tear sheet will find less on them but is still meant to be used. Fair?**

Yes, that matches what the skill's reference says. The Sales/BD tear sheet in the S&P Global plugin starts from three queries: profile and financials, strategy and earnings, and relationships and news. According to the reference, three are usually sufficient, and for well-known companies they return rich results. For smaller or private companies, the second and third queries may be sparse. The reference treats that as acceptable, on the grounds that the qualitative parts of the briefing still deliver value because Claude synthesizes whatever is available into useful framing.